Before signing a multi-month contract with a science museum, the developer of an exhibit guide app needs to know how long her chosen model will remain available. Visitors type questions at kiosks, and she does not want the model withdrawn halfway through a traveling exhibition.

Claude Sonnet 5.6 has a published lifecycle that she can plan around. Anthropic released it on December 21, 2026, and describes it as "the best combination of speed and intelligence". Its status is Active (latest). Retirement will come not sooner than December 21, 2027.

That date is the earliest possible retirement, not a scheduled shutdown. An exhibition that closes in autumn 2027 falls inside the window. For one that runs into 2028, she should not assume availability and should check the status of Claude Sonnet 5.6 again as the date approaches.